Some machines at a drone-inspection company use ARM processors and others use x86 chips. The build engineer keeps two hand-edited container recipes for the agent's sandbox, differing only in which command-line binary they download.

One Dockerfile covers both. The example image for a spawn-script sandbox in Claude Managed Agents (beta) chooses the `ant` CLI download from the `TARGETARCH` build argument:

```dockerfile
FROM your-base-image
ARG ANT_VERSION=2.24.0
ARG TARGETARCH
RUN ARCH=$([ "$TARGETARCH" = "arm64" ] && echo arm64 || echo amd64) && \
    curl -fsSL "https://github.com/anthropics/anthropic-cli/releases/download/v${ANT_VERSION}/ant_${ANT_VERSION}_linux_${ARCH}.tar.gz" \
    | tar -xz -C /usr/local/bin ant
WORKDIR /workspace
VOLUME /workspace
ENTRYPOINT ["ant", "beta:worker", "run"]
```

`ARCH` becomes `arm64` when `TARGETARCH` equals `arm64`, and `amd64` for any other value. The `curl` and `tar` pipeline then unpacks `ant` version 2.24.0 into `/usr/local/bin`. The base image has to provide `/bin/bash`.